One model, four possible homes: that is the constraint on a chess-coaching service whose procurement team has not yet chosen between Google Cloud and Microsoft Foundry. The coach must replace a finished game review with a summary when the student starts a new game.

On-demand compaction, a Messages API beta that needs the `compact-2026-09-04` beta header, returns that summary when the application sends `"compaction": {"type": "summarize"}`.

Choosing from the Microsoft Foundry (hosted on Azure) list keeps all four options open. Its seven models are Claude Opus 5.5, Claude Opus 5, Claude Opus 4.8, Claude Sonnet 5.6, Claude Sonnet 5.5, Claude Sonnet 5 and Claude Haiku 5.5. All seven also appear among the 17 models shared by Microsoft Foundry (hosted on Anthropic), Claude Models on Google Cloud (Anthropic managed) and Claude Models on Google Cloud (Google managed). The reverse does not hold, because ten of the 17 lack an Azure-hosted listing.